Long patches worry the developer of a bike-share maintenance console. He plans to move its coding agent from Claude Sonnet 5 to Claude Sonnet 5.5 and fears that a per-turn token limit will truncate the newer model's work.

Anthropic's measurements offer one data point. On September 24, 2026, Claude Sonnet 5.5 ran Anthropic's subset of SWE-bench Pro, a benchmark of long software-engineering tasks, four times: twice at `high` effort, which is its default, and twice at `medium`. Effort is the setting that trades cost for intelligence. The cap was 16,384 tokens per turn, and it cut off none of the attempts. Those runs used a pre-release build of the model.

The Sonnet 5.5 figures are counted over 478 problems, as are the Claude Sonnet 5 figures beside them, taken from August runs. He can start with the same cap and check his own tasks for cut-offs.